# How three kinds of change reach the research desk

The research-desk workshop in Anthropic's cwc-workshops repository changes a running Claude Managed Agents system in three ways: it upgrades an agent, adds a memory store and revises a skill. Each change takes effect by its own route.

| What changes | When in the workshop | How it takes effect |
|---|---|---|
| The head-of-research agent | Act 2 | As a new version of the same agent |
| The memory store | Act 2 | Attached when a session is created |
| The edgartools skill | Act 4 | Picked up by the next analyst session |

**The agent.** Agents in Claude Managed Agents are versioned. The head of research created in Act 1 is therefore updated and not replaced when the desk is staffed, and its new version carries the full prompt and the dispatch tool it uses to send out analysts.

**The memory store.** Resources attach to a session at the moment it is created. For that reason the workshop restarts the head-of-research conversation after staffing the desk, so that the next session can mount the newly created memory store.

**The skill.** A Skill is a set of instructions that agents load on demand. The desk's custom one, `skills/edgartools/SKILL.md`, explains how to pull SEC data. It goes up once through the Skills API, is versioned, and is attached to the analyst agents, sparing them from working out the API afresh each session. The agents point to it at `version: "latest"`, so after a new version is published, the following analyst session uses it automatically.